**Logging in to the portal as the organization that wants EFS**

*Seems obvious that I'd open portal.anthropic.com with the staff org selected, since that's the one getting Enterprise Frontier Safeguards. Then accept terms and ask for ZDR. Correct order?*

All three of those moves can block the link. Until your internal organization (the one for staff use of Claude) is linked, don't use it to open the Verification Portal (https://portal.anthropic.com), don't accept terms with it, and don't request zero data retention (ZDR) for it.

Start from the other side. In the portal, select the organization that carries your customers' traffic, find the **Enterprise Frontier Safeguards** card under **Programs**, and follow its setup steps. Enterprise Frontier Safeguards (EFS) is in beta, and the resulting link is permanent.